A language-tutoring site tells students "Busy, try again in a moment" for a whole afternoon. The real cause is that the account reached its monthly spend cap, yet the developer's alert for that case never fired.

The bug is branch order. The Claude Messages API returns `enforced_spend_limit_reached`, the error code for the monthly spend cap, with HTTP 429. A general 429 branch placed first, such as `anthropic.RateLimitError` in the Python SDK, catches that code too. Narrow branches belong before broad ones:

```python
client = anthropic.Anthropic()

try:
    client.messages.create(
        model="claude-opus-5-6",
        max_tokens=1024,
        messages=[{"role": "user", "content": "Quiz me on Spanish verbs"}],
    )
except anthropic.EnforcedSpendLimitReachedError as e:
    print("Monthly spend cap reached:", e.api_message)
except anthropic.RateLimitError as e:
    print("Rate limited. Request ID:", e.request_id)
```

With this order, on the latest SDK version, the second branch receives only the other 429 responses.